In Enterprise Frontier Safeguards (EFS), a beta offering from Anthropic, the term "internal organization" applies to a company that offers EFS to its own customers. It means the separate organization that the company's staff, such as engineers and analysts, use for their own work with Claude. This organization can get EFS under the same EFS terms, which puts employee prompts under the same safeguards that cover customers' prompts.